**What the caller gets back when input is rejected**

A message like "Need approval for the thing" has no dollar amount, so an expense-approval agent should refuse it. In a Claude Agent SDK port written in Python, an ordinary function makes that call and hands back readable rejection text, which the run function returns without starting the agent. The OpenAI Agents SDK (`openai-agents` 0.9.3) signals the same block with an exception that calling code must handle, `InputGuardrailTripwireTriggered` from `agents.exceptions`.

```python
import re

def has_dollar_amount_check(user_input: str) -> tuple[bool, str | None]:
    if re.search(r"\$\d+", user_input):
        return True, None
    return False, "I need a dollar amount to process this. Please include one (e.g., '$47')."

allowed, rejection = has_dollar_amount_check("Need approval for the thing")
if not allowed:
    print(rejection)
```